A team behind a recipe-planning assistant moved from Claude Sonnet 5.5 to Claude Sonnet 5.6 and copied their settings unchanged. They now want to know how to regulate how long the model deliberates and what each call costs.

On Claude Sonnet 5.6, adaptive thinking is always on, which leaves the effort parameter as the main control over both thinking volume and request cost. Effort governs how many tokens Claude spends on a response, and the Messages API takes it as `output_config.effort`.

Two things changed in the migration. The levels are calibrated differently from those of Claude Sonnet 5.5, so the old value needs retesting. The default is `medium`, one level below earlier Sonnet models that support effort. The team should set it explicitly, then try other levels on their own tasks.

```python
# Python SDK
client = anthropic.Anthropic()

response = client.messages.create(
    model="claude-sonnet-5-6",
    max_tokens=4096,
    messages=[{"role": "user", "content": "Plan five weeknight dinners."}],
    output_config={"effort": "medium"},
)
```